The metrics logging option in Claude Code limits the reach of zero data retention (ZDR). Claude Code is ZDR-eligible, either through a Commercial organization's Legacy ZDR arrangement with pay-as-you-go API keys or through ZDR for Claude Code on Claude Enterprise. If metrics logging is enabled, however, productivity data such as usage statistics is exempted from ZDR, and that data may be retained.